**Q: We're about to point our service at Claude Opus 5.6 on Claude Models on Google Cloud (Google managed). I figure swapping in the new model ID is the whole job. Am I missing anything?**

**A:** There is a project-level condition to check first. To call Claude Opus 5.6 (`claude-opus-5-6`) on Claude Models on Google Cloud (Google managed), your Google Cloud project must meet one of two requirements:

- It has data sharing turned on.
- It has zero data retention approved for Claude Opus 5.6.

Either one is sufficient. With neither in place, requests to that model return a 403 error. This condition is separate from the IAM requirement, so an identity that holds `aiplatform.endpoints.predict` still gets the 403 when the project meets neither requirement.